Risk detection alert emails from self-hosted Claude Managed Agents include a link only when the server knows the address at which people open its console. No address is assumed by default, so alerts arrive without a link until one is configured. Provide a value such as `https://cma.example.com` in the setting `console.url`, whose environment variable is `CMA_CONSOLE__URL`.